**Where organization-wide coding standards and reminders belong in Claude Code**

Suppose an organization wants Claude Code to follow its code style and quality guidelines everywhere. That material, along with data handling and compliance reminders and general behavioral instructions for Claude, describes how work should be done rather than what the client must block. Managed settings are the layer for hard technical enforcement, so they are the wrong place for it. Content of this kind is written into the managed CLAUDE.md, the centrally deployed instruction file, with the understanding that it guides Claude without guaranteeing compliance.